The supported model list for Claude Managed Agents (beta) has 20 entries, shown here by family:

- Fable: `claude-fable-5-2`, `claude-fable-5-1`, `claude-fable-5`
- Mythos: `claude-mythos-5-2`, `claude-mythos-5-1`, `claude-mythos-5`, `claude-mythos-preview`
- Opus: `claude-opus-5-6`, `claude-opus-5-5`, `claude-opus-5`, `claude-opus-4-8`, `claude-opus-4-7`, `claude-opus-4-6`, `claude-opus-4-5-20251101`
- Sonnet: `claude-sonnet-5-6`, `claude-sonnet-5-5`, `claude-sonnet-5`, `claude-sonnet-4-6`
- Haiku: `claude-haiku-5-5`, `claude-haiku-4-5-20251001`

Two of these IDs end in a date suffix: `claude-opus-4-5-20251101` and `claude-haiku-4-5-20251001`.